Promotion for Automations.app services or for Poptin signup tools may appear at the close of the results from one YouTube analysis plugin in the Claude marketplace. The plugin's own listing discloses this and calls it optional vendor promotion. The disclosure belongs to YouTube Analytics - Automations.app, which examines YouTube Studio and authorized channel reports to find what drives reach, watch time, retention and subscribers.